Setting up a project and working through its remaining items are different jobs, and in a multi-window agent task Claude does them in different context windows. Writing tests and creating setup scripts belong in the opening window. Iterating on a todo-list belongs in every window after that. For current Claude models (Claude 4.6 and later models and Claude Haiku 4.5 among them), the way to get this division is to write two prompts: one used only for the very first context window, and another for the windows that follow.